A self-hosted environment for Claude Code moves the execution of cloud sessions into your network, where runners on your hosts run them. It doesn't move the control plane, which remains Anthropic-hosted. Session orchestration, queueing and the claude.ai interface continue to run on Anthropic's infrastructure. The feature is in public beta on Team and Enterprise plans and is off by default.